**Q: I'm working through Anthropic's "Agents that remember" workshop and just made my memory store. I assume step 2b needs a new agent and a new environment that have memory turned on?**

No, step 2b reuses the same `$AGENT` and `$ENV` that the bootstrap script set up, so only the sessions are new. The step repeats the workshop's earlier no-memory experiment on Claude Managed Agents. In that experiment, one session is told about a talk and a link to notes, and a second session is asked to recall them and has no idea. In step 2b the write test and the recall test run again, this time with the same memory store attached to both sessions. A memory store persists across sessions, and attaching one store to two sessions gives them shared memory.